**Seeing who gave what, when and to which campaign**

To gauge a donor's engagement, get an acknowledgment ready or study patterns in giving, a fundraiser needs the amount of each donation, its date, the donor behind it and the campaign it is tied to. Claude can show those four details from Raiser's Edge NXT in response to a natural-language request. They come from gift records, which Claude views through the Blackbaud connector.